**Q: I've built plenty of agent loops. What actually reaches my client when Claude's sandboxed code fires tool calls concurrently?**

The concurrent calls can show up together as several `tool_use` blocks in one API response. Programmatic tool calling (PTC) lets Claude call your tools from code it runs in the code execution environment. In the Claude Cookbook PTC tutorial of November 24, 2025, `claude-sonnet-4-6` wrote Python that fetched Q3 expenses for all team members in parallel:

```python
expense_tasks = [
    get_expenses({'employee_id': member['id'], 'quarter': 'Q3'})
    for member in team_members
]

expenses_results = await asyncio.gather(*expense_tasks)
```

The engineering team had eight members, and that `asyncio.gather` line produced a single response carrying eight `get_expenses` calls for the client application to handle.